**Q: commercial-legal directory layout?**

The `commercial-legal/` directory, home of the Commercial Counsel plugin in Anthropic's claude-for-legal repository, is laid out like this, with the contents of `skills/` omitted:

```
commercial-legal/
├── .claude-plugin/plugin.json
├── .mcp.json
├── CLAUDE.md
├── README.md
├── agents/
│   ├── renewal-watcher.md
│   ├── deal-debrief.md
│   └── playbook-monitor.md
├── skills/
└── hooks/hooks.json
```

`CLAUDE.md` is the team practice profile, written by the cold-start interview and edited by the user. `.mcp.json` is where the plugin's connectors are configured. The `agents/` folder holds three agent files: `renewal-watcher.md`, `deal-debrief.md` and `playbook-monitor.md`. Alongside these, the directory contains the `.claude-plugin/plugin.json` file, a `README.md` and `hooks/hooks.json`.